**Am I right that the Computer Toolset Quickstart's VNC driver will be sluggish over a network, and that it can't log in with a password?**

Yes on both counts. The example driver in anthropics/claude-quickstarts uses only the Raw encoding, so each screenshot moves the whole screen uncompressed, about 4 MB at 1280×800. The README calls that fine on localhost and slow elsewhere. For authentication, the driver speaks RFB (the protocol behind VNC) at version 3.7 or newer, and only to a server that offers the `None` security type. VNC passwords and servers older than RFB 3.7 are not supported. Because the server runs without a password, the README says to keep it on localhost.